Code ownership, progress updates, and subagent expectations are three prompting fixes that Anthropic recommends for agents on Claude Fable 5.2, and each answers a particular symptom. Saying who owns the code applies when a coding agent copies existing code, or reports problems and then leaves them in place. Keeping users informed applies when long agentic turns look silent. Setting expectations for subagents applies when an agent session starts more subagents than the task needs.